`agents.create()` placed at the top of the hot path, the code that executes on every invocation, has two direct costs in Claude Managed Agents (beta). First, each call leaves behind another persisted agent, so orphaned agents accumulate. Second, each invocation pays the create latency and gains nothing from it. The call belongs in setup code, with every run loading the stored agent ID and calling `sessions.create()`.